Redirects are never followed when Anthropic delivers Claude Managed Agents (beta) webhooks. The first `3xx` response puts the endpoint in the `disabled` state immediately, with the reason `auto-disabled: endpoint URL returned a redirect (3xx)`. To relocate a receiver, add an endpoint with the new URL and the same event types, then delete the old endpoint. The added endpoint comes with its own signing secret, so set `ANTHROPIC_WEBHOOK_SIGNING_KEY` to that secret.